**Runtime keeps accruing after the turn stopped**

If a thread remains `running` and accrues runtime after its turn has stopped, open scripts are a likely reason. With async tools in Claude Managed Agents (beta header `managed-agents-2026-04-01`), the scripts through which the agent calls its tools survive most stops, and no time limit cuts them off. The budget stop is a partial exception, because there the server ends some of them on its own. The control that you have for ending open scripts is an interrupt of the agent.